Hikers on five continents ask a trail-guide app for route advice at all hours. Its developer does not care which AWS region answers and only wants the feature to stay up without paying extra.

On Claude in Amazon Bedrock (the `bedrock-mantle` endpoint), the global endpoint fits that goal. It routes dynamically across all available regions for maximum availability and has no pricing premium, whereas a regional endpoint, which resolves to one specified region, costs 10 percent more.

The developer should confirm that the app's model is on the global endpoint's list:

- Claude Fable 5.1 and Claude Fable 5
- Claude Opus 5.5, Claude Opus 5, Claude Opus 4.8, and Claude Opus 4.7
- Claude Sonnet 5.5 and Claude Sonnet 5
- Claude Haiku 5.5 and Claude Haiku 4.5